**I found a file in Anthropic's claude-cookbooks repo called policy_manual.md that says a car is totaled when repairs reach 75% of its value. Is that an actual insurance rule I can rely on?**

No. The file at `cost_optimization/assets/policy_manual.md` in the claude-cookbooks GitHub repository is sample data. It is written as an internal auto claims adjudication manual for Acme Insurance, a made-up company, complete with a document ID (CLM-ADJ-2024.3) and an effective date of January 1, 2024. The 75% figure is that manual's standard total loss threshold, measured against actual cash value. Like the $250 towing limit, the 5-business-day deadline to notify the other driver's insurer, and denial codes such as EXCL-07, it belongs to the example document and describes no real insurer's rules.